**Resumption token lifetime for batch requests**

The resumption token, which continues a paused Claude turn in the Resumable Messages beta (`resumption-2026-10-08`), lasts 24 hours. The clock starts when the response that produced the token completes, not when the Message Batch ends. A token from a batch can therefore expire soon after the batch finishes, so send it back as soon as the results are in hand. It needs to be valid only at the moment the new batch is created.